**How can I tell untagged projects from usage with no project at all?**

*My tag report has a blank bucket, and I'd love to know what's actually in there before I go chasing people to tag things!*

Group the Usage and Cost Analytics API report by both project and project tag. Some rows with no project or no tag value are expected, and that combined grouping shows the two kinds apart:

- Rows with no project ID, which have no tag value either.
- Rows with a project ID but no tag value.

To list only the rows without a tag value, filter for usage with no value. A report that includes chat and session tags is a separate case, diagnosed by why a `tags.claude_apps` value is `null`. These reports are in beta (header `analytics-usage-cost-2026-08-24`).